**The stateless follow-up pitfall in the Anthropic API**

Stateless requests cause a specific mistake in the Anthropic API. Suppose a first request asks Claude "What is quantum computing?" and gets a good response. A second request then contains only "Write another sentence". Since the API stored nothing from the first exchange, Claude has no idea what the follow-up refers to. It writes a sentence about something completely random, because the quantum computing discussion is not part of the request it received.